**What does one External Storage record look like when I list them through the Claude API? I haven't called the endpoint yet.**

The example response for the beta List External Storage endpoint (`GET /v1/organizations/external_storage`) shows this object inside the `data` array:

```json
{
  "id": "estrg_01SDCCSbTxrXDpWc1phhtcfK",
  "created_at": "2024-10-30T23:58:27.427722Z",
  "display_name": "display_name",
  "provider_config": {
    "account_id": "111122223333",
    "bucket_name": "acme-safety-retention",
    "region": "us-east-1",
    "type": "aws"
  },
  "setup_template_version": "2",
  "status": {
    "type": "pending_configuration"
  },
  "type": "external_storage",
  "updated_at": "2024-10-30T23:58:27.427722Z",
  "user_profile_id": "uprof_01SDCCSbTxrXDpWc1phhtcfK"
}
```

In this example, `id` starts with `estrg_` and `user_profile_id` starts with `uprof_`. The `status` field is an object with its own `type`, not a plain string, and the top-level `type` is `"external_storage"`. The remaining fields are `created_at`, `updated_at`, `display_name`, `provider_config` and `setup_template_version`.